Whether an organization works with Amazon Bedrock, Claude Platform on AWS, Claude Models on Google Cloud (Anthropic managed) or the Claude API, it has a route to Anthropic's managed agent harness. The four are not identical: on the first three, certain features and the behavior of sessions (running agent instances) differ from the Claude API. On all four the harness is a beta product named Claude Managed Agents, and `managed-agents-2026-04-01` is its beta header value.